A web agency's tester has connected a model to a client's source code, but it keeps guessing about whether a suspicious route can be reached. What else should it be allowed to use?

In "Using LLMs to secure source code" (May 27, 2026), Anthropic recommends giving the discovery agent, which searches for vulnerabilities, tools to search and read the codebase, such as `grep` and `glob`, plus security tools the team might use, such as SAST (static analysis) scanners or fuzzers. It also suggests asking the model which tools a task needs, providing them, and letting it build its own.

Anthropic describes one pentesting team that added tools to send requests, check responses and query traffic logs. The agent no longer had to guess about reachability and could test each candidate against the running application, improving that team's true-positive rate to nearly 100 percent.